**Workspace 30-day retention applies to all models**

30-day retention for a workspace is how a Claude API organization with legacy zero data retention (Legacy ZDR) can use Covered Models, the models such as Claude Opus 5.6 and Claude Fable 5.2 that require it. The setting is bounded by workspace, not by model. Requests from that workspace to every model are covered, including models that aren't Covered Models, and the organization's remaining workspaces keep Legacy ZDR. The default workspace needs extra care, because retention there can also cover requests from people who didn't choose a workspace.